**Deferring a tool's outcome in a Java application that uses Claude**

When a custom tool can't finish for minutes, a Java program can acknowledge the call and let Claude carry on. On the Messages API this is done with async tools: the acknowledgment is a tool result whose builder, `ToolResultBlockParam.builder()`, gets `.status(ToolResultBlockParam.Status.RUNNING)`.

Claude signals that it is idle until a result comes by calling the wait tool, declared here with a limit of 600 seconds:

```java
ToolUnion.ofWaitTool20261101(WaitTool20261101.builder().maxWaitSeconds(600L).build())
```

A client allowed 10 retries comes from `AnthropicOkHttpClient.builder().fromEnv().maxRetries(10).build()` in the Java SDK.